**Python SDK: what does the request look like that finally delivers my async tool's output?**

Call the Claude API's `client.messages.create` with the custom tool and the wait tool (which lets Claude wait for results) in `tools`, and send the full history. Claude's `wait` call is a `tool_use` block with empty `input`. The last `user` message answers that call, then reuses the original `tool_use_id` for the final output, which needs no `status`.

```python
client = anthropic.Anthropic()

response = client.messages.create(
    model="claude-opus-5-6",
    max_tokens=1024,
    tools=[
        {
            "name": "run_tests",
            "description": "Run the test suite of one package. A run takes minutes.",
            "input_schema": {
                "type": "object",
                "properties": {"package": {"type": "string"}},
                "required": ["package"],
            },
        },
        {"type": "wait_20261101", "name": "wait"},
    ],
    messages=[
        {"role": "user", "content": "Run the tests of the api package and tell me what failed."},
        {"role": "assistant", "content": [
            {"type": "tool_use", "id": "toolu_01", "name": "run_tests",
             "input": {"package": "api"}},
        ]},
        {"role": "user", "content": [
            {"type": "tool_result", "tool_use_id": "toolu_01",
             "content": "Started job 12. The tests are still running.",
             "status": "running"},
        ]},
        {"role": "assistant", "content": [
            {"type": "text", "text": "The tests are running."},
            {"type": "tool_use", "id": "toolu_02", "name": "wait", "input": {}},
        ]},
        {"role": "user", "content": [
            {"type": "tool_result", "tool_use_id": "toolu_02",
             "content": "A result arrived."},
            {"type": "tool_result", "tool_use_id": "toolu_01",
             "content": "227 passed, 1 failed: test_login"},
        ]},
    ],
)
```